A stuck pod can hold up the shutdown of a Claude Enterprise MCP tunnel's departing Helm install. The commands below scale the deployment down and allow 330 seconds for the gateway pods to be deleted. Use the install's own cluster context and name.

```bash
kubectl -n mcp-tunnel scale deployment/mcp-tunnel --replicas=0
kubectl -n mcp-tunnel wait --for=delete pod --timeout=330s \
  -l app.kubernetes.io/instance=mcp-tunnel,app.kubernetes.io/component=gateway &&
  helm uninstall mcp-tunnel -n mcp-tunnel
```

Should time run out, look for the culprit with `kubectl -n mcp-tunnel get pods` before retrying. The `&&` means that only a successful wait leads to `helm uninstall`.